After a second model was added as a backup for refused requests, a mobile app testing bot began returning 400 errors, but only in conversations where device test suites run in the background.

Those conversations use async tools on the Claude Messages API, and server-side fallback works with them under limits. The limits apply to any request that has the wait tool (which Claude calls to wait for async work), a running result (the call is still in progress), or a late result (sent after the call's first result). In such a request, each model listed in `fallbacks` must support async tools, or the request returns a 400 error.

Moving the retry into the bot's own code doesn't remove the requirement: a model that you fall back to on the client side must support async tools too. Check every backup model and list only those that support them.